# Design note: memory and self-hosted sandboxes for a Claude Managed Agents service

**Context.** Our Python service runs agents on Claude Managed Agents (CMA) through the Anthropic Python SDK. The design calls for agent memory, sandboxes that we host ourselves, and dreaming over our memory stores. This note records which SDK release introduced each dependency.

**Memory.** CMA Memory entered public beta in version 0.97.0 on 2026-04-23. The `agent-memory-2026-07-22` beta header was added later, in 0.116.0. That release is dated 2026-07-02, earlier than the date written in the header's name.

**Dreaming.** Version 0.117.0 (2026-07-16) added support for dreaming, along with support for MCP Tunnels. A dream is created against an input memory store. Since 0.122.0 (2026-08-13), dream creation accepts `output_behavior`, which selects between two results: create a new memory store, or update the input store in place. We choose a new store so that the input stays available for comparison.

**Sandboxes.** Self-hosted sandboxes, with sandbox helpers in the client, were supported from 0.103.0 (2026-05-19). Memory for self-hosted sandboxes came three months later in 0.125.0 (2026-08-19), which also added the Managed Agents web search config.

**Orchestration.** Multiagents, outcomes, webhooks and vault validation were added in 0.100.0 (2026-05-06). Deployments and environment variable credentials followed in 0.109.0 (2026-06-09).

**Decision.** The latest dependency is self-hosted sandbox memory, so the minimum SDK version is 0.125.0. A pin at 0.103.0 would cover self-hosted sandboxes but would predate sandbox memory, dreaming, `output_behavior` and deployments.